A graduate student shows a detail pane whenever his Python lab-automation agent looks up a single step of an experiment. The pane crashed once, when the agent asked for a step that didn't exist.

The lookup is the `TaskGet` tool in the Claude Agent SDK for Python. It takes a `taskId` and returns a `task` object with `id`, `subject`, `description`, `status`, `blocks`, and `blockedBy`, the last two being lists of strings. When the ID is not found, `task` is `None`, so check before indexing. With the tool's output dict in `output`:

```python
task = output["task"]
if task is None:
    print("Task not found")
else:
    print(task["subject"], task["status"], task["blockedBy"])
```

`TaskGet` is available by default only on Claude Opus 4.7, Claude Sonnet 4.6, Claude Haiku 4.5, and earlier models in Claude Code v2.1.268 and later. Other models require opting in.